# Worked example: building a weekly report plugin and watching its use

Priya works at a company on Claude's Team plan and wants her group's weekly report process captured in a Claude plugin, a package that can hold skills, commands, MCP connectors and agents.

**Building it.** On the plugins page at claude.ai/customize/plugins she selects **Add** and sees two ways to make her own. **Create a plugin** opens an editor for writing the files directly, and **Create with Claude** starts a conversation in which Claude builds the plugin with her. She picks the conversation. Building the plugin as a folder for other people to install is also possible.

**Distributing it.** Team and Enterprise plans let her share the plugin with specific people or publish it to the organization. She shares it with two teammates first, then publishes it.

**Checking use.** Once the published copy is live in her organization, her plugin's page shows that copy's organization figures. **Activity** reads 46, the number of runs in the last 30 days. Since she opened the plugin from her own list, she also sees **You**, which reads 9 and covers her runs in the last 90 days. Her page has a **Skills** tab, which gives each skill's runs in the last 30 days. A teammate who opens the plugin Priya shared directly doesn't see the organization figures, because pages for shared plugins omit them.

**Going wider.** Priya can also submit a plugin she builds to Anthropic's directory. After it's published there, people on Free, Pro, Max, Ultra, Team, and Enterprise plans can find and add it.